**`code_challenge_methods_supported` in MCP authorization**

`code_challenge_methods_supported` is a field that should appear in the metadata of the authorization server that issues tokens for a Model Context Protocol (MCP) server. The example servers in the MCP authorization guide call the address of that metadata `METADATA_URL`; open it and look for the field. MCP clients differ here: some work when it is missing, and others refuse to connect. When a client won't start the OAuth flow, verify the field and also verify that the metadata's `issuer` matches the server's Protected Resource Metadata (PRM) document.